Dozens of documents, each over 100,000 tokens, can quickly fill a model's available context window, and CEO Cecilia Ziniti said many of her platform's users work with sets of that size. To handle them, her company created its own knowledge management system, which supplies the pertinent documents, sections, and metadata at the point an attorney's workflow needs them. The company is GC AI, maker of a legal platform for in-house teams.